At month end, a part-time bookkeeper for a hair salon in Kuching has a long bank statement to get through. She is willing to have Claude help, but she has one question first: will the statement's lines go into the salon's accounts unseen, or will she get to look at them?

The salon uses Taokeh, accounting software for Malaysian small businesses, with the Taokeh connector that links Claude to its company. With this connector, bank statement lines land in a review queue, a list of lines waiting for a person. A person confirms each one, so the bookkeeper goes through them line by line.

This matches how the connector treats other writing: receipts and supplier bills become pending drafts that someone approves in Taokeh, and nothing posts by itself. The connector's tool list also includes one named `bank_review_queue`.